**Monitor commands reaching a shell-command hook in the Agent SDK**

From Claude Code v2.1.314 onward, a Claude Agent SDK hook written for shell commands can also be called for Monitor commands. This happens on the `PreToolUse` event and the `PermissionRequest` event. The callback's power over a Monitor command is one-sided: denial works, approval does not. The hooks affected are the ones registered to run for Bash commands, as in this TypeScript example with your own `myCallback`:

```typescript
PreToolUse: [{ matcher: "Bash", hooks: [myCallback] }]
```

The pattern responsible for both behaviors is the `'Bash'` matcher.